# Comparison: status pills and machine boxes in Claude for Manufacturing

The Claude for Manufacturing artifact style guide defines three semantic colours, `--good`, `--warn` and `--critical`, each as a strong token with a matching soft token such as `--good-soft`. Two components use these pairs to show state: the status pill, a small stamp of text, and the machine box in the floor schematic, the SVG drawing of a plant's floor.

| | Status pill | Machine box |
|---|---|---|
| Soft token | Background | Fill |
| Strong token | Text colour | Stroke |
| Font | `--font-body`, weight 600 | `--font-mono` |
| Size | `--text-xs` | Never below `--text-xs` |
| Wording | Samples are Matched, Review, Blocking | `OK`, `WATCH`, `POOR`, `DOWN`, `NO DATA`, `OEE N/A`, `UNCONFIRMED` |

The pill is rectangular with a 2px radius, uppercase and letter-spaced. It may use semantic colours only, never the accent.

```css
.status {
  display: inline-block;
  padding: 0.15rem 0.55rem;
  border-radius: 2px;
  font: 600 var(--text-xs) var(--font-body);
  text-transform: uppercase;
  letter-spacing: 0.04em;
}
.status--good { background: var(--good-soft); color: var(--good); }
.status--warn { background: var(--warn-soft); color: var(--warn); }
.status--critical { background: var(--critical-soft); color: var(--critical); }
```

Machine boxes have a further treatment outside the three colours. A machine in the No data, OEE N/A or mapping-not-confirmed case is drawn in `--paper` with a dashed `--line` stroke. The schematic also shows zones, which are `--paper-raised` rectangles or outline polygons stroked with `--line` and named in `--text-sm`, `--ink`.

Every machine box prints its state word next to the machine's name and figures. The guide gives the rule behind this as "Colour is never the only signal."